**Getting a stronger model's opinion at key moments in Claude Code**

A developer may want a stronger model to weigh in only when a hard decision comes up: an approach is about to be locked in, the same error has appeared again, or work is about to be called finished. Claude Code offers this by letting the main model escalate to a second, usually more capable model. The person picks that second model, while the timing of each consultation is left to Claude. This arrangement is the advisor tool, which is deprecated and scheduled to turn off in January 2027.